A linked customer's Claude organization may be impossible to bill, for instance when billing has not been set up for it. A request that sets `billing_policy` with `bill_to` as `"user_profile"` can then be refused by the Claude API. In the Linked billing beta, the code to watch for in this situation is `user_profile_not_billable`, and an unbillable organization is one thing it can mean.